Between 2 and 7 minutes is all that a single lesson requires, so a researcher with a short gap in the day can finish one. In most cases that time goes to a practical exercise carried out in Claude. This lesson format belongs to Claude Academy's AI Fluency for Scientists course, which is in beta.